**All I have is an API key. Claude Tag's custom connector form offers Bearer, Basic and Body parameter. Which one do I want?**

It depends on where the API expects the secret. These three credential types differ as follows.

**Bearer** fits most SaaS REST APIs. It sends an API key or token in this header:

```
Authorization: Bearer <token>
```

**Basic** is HTTP Basic authentication:

```
Authorization: Basic <base64(user:password)>
```

**Body parameter** covers APIs that want the token in the request body or the query string instead of a header.

With a single API key for a typical SaaS REST API, Bearer is the likely match. The service's API authentication docs will confirm which form it expects.